Effort on Claude Fable 5.2 (`claude-fable-5-2`) defaults to `high`. It is the Claude API parameter that sets how deeply the model thinks, and because adaptive thinking is always on for Claude Fable 5.2, effort is how a developer adjusts that depth. Teams migrating from Claude Fable 5.1 rerun their evals and include an effort sweep, which means repeating the same evals at several effort levels. The sweep takes `high` as its first point, since that is the level requests get when none is chosen, and then moves to other levels such as `medium` and `low`.